Piping a downloaded script into a shell is something the lead of a small mapping-software studio prefers to avoid. Her Mac gets its tools from a package manager, and her colleague builds command-line tools with the Go toolchain he already has. Both want Anthropic's terminal client for the Claude API.

The Anthropic CLI, `ant`, has an install route for each of them. On macOS, Homebrew installs it from Anthropic's tap:

```sh
brew install anthropics/tap/ant
```

Her colleague can build from source, which requires Go 1.26.11 or later:

```sh
go install github.com/anthropics/anthropic-cli/v2/cmd/ant@latest
```

He should check his Go version first, since 1.26.11 is the minimum. The module path includes `/v2/` and ends in `cmd/ant@latest`. Either route gives them the `ant` command, which exposes every Claude API resource as a shell subcommand.